An admin at a manufacturing firm supports two teams that use Claude Tag in their on-call channels. One team wants Claude to carry out an approved rollback. The other prefers that an engineer type every production command and only wants the step spelled out.

The admin controls this through permissions. What Claude Tag can do in a channel's tool connection depends on the access and permissions the admin gives it there. In an on-call channel, that choice decides whether Claude runs the rollback step itself or writes it out for a person to run. She gives the first channel's deploy connection the access needed for the rollback and withholds it in the second. Where Claude does run the step, it waits for the on-call engineer's approval in the alert's thread.